**Q: Compaction, tool-result clearing, memory: they all sound like "make the context smaller" to me. How do I choose for my Claude API agent?**

They are easy to confuse because all three make the context window more efficient, but each targets a different problem:

- **Bulky document reads** call for tool-result clearing, which drops old, re-fetchable results.
- **Long analytical conversations** call for compaction, which summarizes the window.
- **Knowledge that must survive between sessions** calls for memory, which stores notes in persistent external storage.

Start by diagnosing which problem your workload has. Some have all three. A long-running research agent that reads a corpus of documents, takes notes and builds on its findings across multiple sessions is one example, and the strategies can be used independently or together.